# Four misconceptions about what breaks Claude API preserved thinking

Preserved thinking lets earlier `thinking` blocks be replayed to the Claude API, subject to a prefix check that the conversation before each block is unedited. Developers often freeze more of the request than the check requires, and occasionally less.

**"Cache markers must stay where they were first placed."** They can move. Adding, moving or removing `cache_control` anywhere leaves the check unaffected. Likewise `service_tier`, `metadata` and `stream` are not compared today, so they need no per-conversation pinning.

**"Thinking settings are locked once a thinking block exists."** Today the compared prefix includes neither the `thinking` configuration nor `output_config`. A client can raise effort for a difficult turn and lower it for the next, and the blocks from earlier turns remain valid.

**"A different `model` value counts as an edit."** It never fails the prefix check by itself. It is not ignored either: each `signature` records the model that produced the block, and a separate model check decides whether the current model reads that producer's blocks. That check is reported as `model_binding_mismatch`. As observed with `claude-opus-5`, `claude-opus-5-5`, `claude-fable-5` and `claude-fable-5-1` as of 2026-09-03, a model switch did not fail the request, and an unreadable block was dropped.

**"Removing a thinking block has the same effect wherever it sits."** Position decides the result. Trimming from the oldest end or the newest end gives up the reasoning in the trimmed blocks, and the survivors still verify. Taking a block out of the middle invalidates all thinking blocks that follow the gap. With five blocks in separate turns, dropping the first leaves four valid, whereas dropping the second invalidates the third, fourth and fifth.